With Box credentials created and the secret script already on every laptop, a newly hired admin at a construction firm opens Claude Desktop and hunts for a place to register Box for the whole company.

The place is the Enterprise Admin Console, on the web. For Claude Desktop on third-party inference, he proceeds like this:

1. Go to claude.ai and open **Organization settings**.
2. Open the **Connectors** page under **Desktop 3P**.
3. Under **Managed MCP servers**, click **Add → Blank**.
4. Fill in the entry for Box's remote MCP server, `https://mcp.box.com`.
5. Click **Save changes**.

Users' apps then pick up the new entry. One entry holds one script path, so a firm with both macOS and Windows devices repeats the steps once for each operating system.